The Chargebee plugin for Claude lists 24 tools in the Claude marketplace. Two are agent tools: `docs_explanation_agent_as_tool` and `code_generation_agent_as_tool`. The other 22 are lookup tools, and each name begins with one of six prefixes that marks its group: `customer_lookup`, `data_lookup`, `products_lookup`, `subscription_lookup`, `payment_intent_lookup` or `invoice_lookup`.